**Q: I want to try authorizing users from inside Zoom, but I don't know which package to import or how to set it up first. What comes at the very start?**

The frontend of the In-Client OAuth example in the partner-built Zoom plugin (Anthropic's knowledge-work-plugins repository) imports `zoomSdk` from the `@zoom/appssdk` package and calls `zoomSdk.config()` before it does anything else:

```javascript
import zoomSdk from '@zoom/appssdk';

await zoomSdk.config({
  capabilities: ['authorize', 'onAuthorized', 'getUserContext'],
  version: '0.16'
});
```

Three capabilities are listed: `authorize`, `onAuthorized` and `getUserContext`. The version is the string `'0.16'`. In the example this call is the first statement of the `init()` function, ahead of the authorization status check, the event listener and the call to `zoomSdk.authorize()`.